**Q: Part of our stack is still pinned to `claude-haiku-4-5-20251001`. Must we move to the newest models to use the Files API?**

No upgrade is needed for that. `claude-haiku-4-5-20251001` is among the supported models for the Claude Files API, as are other earlier models such as `claude-sonnet-4-6` and `claude-opus-4-5-20251101`. Newer models are supported too, including `claude-fable-5-2`, `claude-mythos-5-2`, `claude-opus-5-6`, `claude-sonnet-5-6`, and `claude-haiku-5-5`. The file type still matters: referencing a `file_id` (the ID of an uploaded file) in a Messages request works on models that support the given type of file. Images work on all current Claude models, while PDFs and code execution file types have their own model support.